# Questions about `gaps` in Claude Desktop's migration status file

Claude Desktop 4.16336.0 and later record the move from a cloud provider setup, Claude (third-party), to Claude Enterprise in `history-import-status.json`. Each entry in it has a `gaps` field.

**What puts a step in `gaps`?**
The step found something to migrate and couldn't bring all of it. Examples are a plugin that Claude couldn't install, or local MCP servers that were left for **Settings > Privacy > Import**.

**Which names can appear?**
Claude's own step names, the same ones used in `pending`, the list of steps not yet run. They include `sessions`, `projects`, `scheduledTasks`, `memory`, `skills`, `plugins` and `extensions`.

**What does `memory` mean there?**
Some of the user's memory exists only in the Claude (third-party) data.

**Can an entry be `complete` and have gaps?**
Yes. That state says the applicable steps have run, and gaps can remain alongside it.

**A user imported the missing items by hand. Why is the step still listed?**
Claude doesn't take a step out of `gaps` after someone adds the left-behind items with **Settings > Privacy > Import**.

**What does `null` mean?**
An earlier release began the migration for that entry and kept no record of gaps.

**Does an empty list prove that everything arrived?**
No. Chats that a user begins with the cloud provider after the migration are never reported. Neither are Code sessions that Claude doesn't offer to migrate, for instance those in untrusted folders, or those on an SSH host whose matching folder on this computer isn't trusted.